**Q: Some of my Python calls to Claude need a beta flag and some don't. Can one helper cover both?**

It can. In the Anthropic Python SDK, requests that pass a `betas` argument go through `client.beta.messages.create`, and other requests use `client.messages.create`. A helper can check its keyword arguments and pick the method (`MODEL` is your model ID):

```python
import anthropic

client = anthropic.Anthropic()

def call(messages, **kw):
    create = client.beta.messages.create if "betas" in kw else client.messages.create
    return create(
        model=MODEL,
        max_tokens=2048,
        messages=messages,
        **kw,
    )
```

Calling `call(messages)` takes the standard route. Adding `betas=["context-management-2025-06-27"]`, as context editing requires, takes the beta route. This is handy when you run the same agent loop with and without a beta feature.